The workload identity federation variables outrank the active profile on disk in the Claude API Python SDK v2 and TypeScript SDK v1, when no credential is passed in code. The active profile is the one the `active_config` file names, otherwise `default`. TypeScript v0 placed that profile ahead of the federation variables. Python v1 did the same when `ANTHROPIC_CONFIG_DIR` was set or an `active_config` file existed. `ANTHROPIC_PROFILE` ranks above federation, so setting it keeps the profile in use.